**"Beta" makes me nervous. How much manual opt-in work is there?**

*Evaluating Claude Managed Agents for a side project, and I don't want to sprinkle magic strings all over my code. How bad is it with the official SDK?*

There is very little. Managed Agents is in beta, so its features are enabled by beta headers, but the Anthropic SDK sets them automatically: `managed-agents-2026-04-01` on agent, environment, session, vault, deployment and deployment run calls, and `agent-memory-2026-07-22` on memory store calls. The exception is listing a session's files. A `client.beta.files.list` call filtered by `scope_id` needs the header passed by hand, as in this TypeScript:

```typescript
client.beta.files.list({ scope_id: session.id, betas: ["managed-agents-2026-04-01"] });
```

Don't copy that option onto memory store calls, where the two headers together return a 400.